Two engineers at a home-care agency, which has a signed Business Associate Agreement (BAA) with Anthropic, disagree over one tool. One argues that the Claude API's web fetch tool qualifies for zero data retention (ZDR) and ran without errors, so requests containing protected health information (PHI) can use it.

The other engineer, who objects, is right. ZDR eligibility and BAA coverage are separate questions. The web fetch tool is marked "Yes" for ZDR and "No" for HIPAA, and the HIPAA Implementation Guide at `https://trust.anthropic.com/resources` lists it as not covered. A ZDR arrangement doesn't block a feature like this, so a successful request proves nothing about coverage. Before sending PHI through any feature, the team checks the HIPAA Implementation Guide as well as the feature eligibility tables. The signed BAA is the official source of truth for which features are covered.